**400 when grouping Claude costs by a project tag**

*Grouping by our cost-code tag gives a 400. Why?*

Two causes are worth checking in the Usage and Cost Analytics API, where reports by project and project tag are in beta (header `analytics-usage-cost-2026-08-24`).

One possibility is that your organization has no access to project tags. The support article "Track spend by cost code with project tags" (https://support.claude.com/en/articles/18251257-track-spend-by-cost-code-with-project-tags) explains who has access.

The other is that the request groups by a tag key, the identifier for a tag, that your organization never created. Open the tags page in claude.ai at https://claude.ai/admin-settings/tags and compare the key in your request with the tag's name there.